**Q: Web fetch calls inside Claude's Message Batches API: supported? Priced differently?**

A: Supported, and priced the same. A request sent through the Message Batches API can include the web fetch tool, which lets Claude retrieve full content from webpages and PDF documents. A tool definition looks like this:

```json
{"type": "web_fetch_20250910", "name": "web_fetch", "max_uses": 5}
```

Web fetch tool calls made in a batch are priced the same as web fetch calls in regular Messages API requests. On the Claude API the tool adds no charge beyond standard token costs for the fetched content that enters the conversation context. The `max_content_tokens` parameter guards against large pages consuming excessive tokens.